A logistics startup has two projects. One is a shipment-status chatbot that sends messages to Claude directly. The other is an agent that works in sessions and needs to call the company's own routing functions. The team wants SDK help with executing its functions in both projects, and it needs to know where both are covered.

The SDK tool runner, the helper that runs a developer's tools when Claude calls them, covers both cases on two platforms: the Claude API and Claude Platform on AWS. On each of these, it is supported in beta with the Messages API and in beta with Managed Agents, for all models. The chatbot uses the tool runner with the Messages API. The session-based agent uses the session tool runner with Managed Agents, which is available in the Python, TypeScript and Go SDKs.